**Q: I want to retire an old agent in Claude Managed Agents, but a few sessions are still working. My understanding is that archiving it won't stop them. Have I got that right?**

A: You have. An archived agent becomes read-only. Sessions that already exist keep running, while new sessions can no longer reference that agent. Archive is one of three lifecycle operations for an agent, which is the reusable, versioned config of model, system prompt, tools, MCP servers and skills. The other two are update, which produces a new version, and list versions, which returns the full history.